The `--admin` flag of `ant auth login` adds the `org:admin` scope to the scopes that a sign-in already requests, producing an access token for the Claude Platform Admin API. It needs the latest `ant` CLI. The full sequence changes environment variables, so it belongs in a shell kept for administration.

```bash
# An asterisk marks the active profile
ant profile list

unset ANTHROPIC_API_KEY

ant auth login --profile admin --admin
export ANTHROPIC_AUTH_TOKEN=$(ant auth print-credentials \
  --profile admin --access-token)
```